The Claude Enterprise Analytics API, the Claude Code Analytics API, and the Compliance API answer different questions. The first two are Anthropic's analytics APIs, and they return aggregated usage and cost figures for IT, FinOps, and platform teams. The Compliance API returns per-event records for security, legal, and compliance teams, such as an `Activity` record of type `claude_chat_created` with its actor and timestamp. Pick by whether the question concerns aggregates or individual events.